Law-enforcement data points a launch review to CJIS, and tax data points it to IRS Publication 1075. A public-sector launch also calls for raising state procurement rules, FAR / DFARS, CMMC where applicable, FedRAMP at its Low, Moderate and High levels, and state-level equivalents such as StateRAMP. Claude gets this set of regimes from the government/public sector overlay in the launch-review skill of the product-legal plugin, which Anthropic publishes in its claude-for-legal repository.